**Treating one MCP tool differently from the rest of its server**

A single tool on an MCP server may need to be switched off, or given its own permission policy, while the other tools keep the server-wide defaults in `default_config`. With the `anthropic_beta_agent` resource of the Anthropic Terraform provider, the tool is identified by its `name`, which is required and may be 1-128 characters. An optional Boolean `enabled` or an optional `permission_policy` then takes precedence over the default for that tool. Such items go in the list `tools.mcp_toolset.configs`.

```terraform
mcp_toolset = {
  mcp_server_name = "my_server"
  default_config  = { enabled = true }
  configs         = [{ name = "my_tool", enabled = false }]
}
```